For an authorization server connected through Claude Tag's Federated agent access, the identity token's `aud` claim takes one of two values. Normally it is the server's issuer identifier exactly as entered when the server was connected, an HTTPS URL on the same host as the token endpoint, for example `https://auth.example.com`. When the issuer identifier field was left empty, `aud` is instead the token endpoint URL exactly as registered, for example `https://auth.example.com/oauth2/token`.